**Q: Best use cases for Claude's Google Docs connection?**

Four uses are named in the Google Docs listing in the Claude marketplace. The first is revising reports. The second is turning rough notes into a polished draft. The third is reviewing a document that someone shared with you, and the fourth is applying feedback across a long document. Those jobs draw on the abilities that the same listing describes: Claude can read and edit documents, summarize them, rewrite or add sections, fix formatting, and leave comments or respond to suggestions. If your starting point is a page of meeting notes in Google Docs, for example, that matches the rough-notes-to-draft case.